Go-to-definition, find references, hover information, and diagnostics become available to Claude Code in PHP files once a machine meets two requirements. One is that `intelephense`, the command for the Intelephense PHP language server, can be found on the `PATH`. The other is that a particular plugin from Anthropic's `claude-plugins-official` repository is enabled in Claude Code, namely php-lsp.